# Worked example: logging every tool call of a managed-agents session

A team hosts its own environment for managed-agents sessions and wants one log line per tool call. The Anthropic TypeScript SDK offers three beta pieces for self-hosting: the full worker `client.beta.environments.work.worker({ ... })`, the poller `client.beta.environments.work.poller(...)`, and the session tool runner `client.beta.sessions.events.toolRunner(...)`. Observing each call, like managing the work lifecycle by hand, is a case for driving the last two directly.

```ts
import {
  betaAgentToolset20260401,
  setupSkills,
  type AgentToolContext,
} from '@anthropic-ai/sdk/tools/agent-toolset/node';

const environmentKey = process.env.ANTHROPIC_ENVIRONMENT_KEY!;
const sessionClient = client.withOptions({ authToken: environmentKey });

for await (const work of client.beta.environments.work.poller({
  environmentId: process.env.ANTHROPIC_ENVIRONMENT_ID!,
  environmentKey,
})) {
  if (work.data.type !== 'session') continue;
  const ctx: AgentToolContext = { workdir: '/workspace', client, sessionId: work.data.id };
  const cleanupSkills = await setupSkills(ctx);
  try {
    for await (const call of sessionClient.beta.sessions.events.toolRunner(work.data.id, {
      tools: betaAgentToolset20260401(ctx),
    })) {
      console.log(`${call.name} -> ${call.isError ? 'error' : 'ok'}`);
    }
  } finally {
    await cleanupSkills();
  }
}
```

The second client exists because per-session calls authenticate with the environment key too, which `withOptions({ authToken: environmentKey })` provides. The outer loop skips any item that is not a session.

For a session, `setupSkills(ctx)` downloads that session's skills into `{workdir}/skills/<name>/`, which is under `/workspace/skills/` here. It resolves to a cleanup function, and the `finally` block awaits that function after the inner loop.

Each value from the inner loop exposes `name` and `isError`, the two fields the log line prints. The session tool runner sends no heartbeats for the work item; the worker is the piece that does. The toolset runs shell and file operations directly on the host, so this process belongs in a container or another isolation boundary the team controls.